**Q: I figure the quick setup for employment-legal still has me spell out our severance posture and termination flags, just faster. True?**

Not true. The quick path of the `cold-start-interview` skill in the `employment-legal` plugin (anthropics/claude-for-legal), described as taking 2 minutes, asks only two things: Part 0, which covers your role, practice setting and integrations, and your jurisdictional footprint, meaning the states and countries with employees. Everything else in the configuration is written with `[DEFAULT]` markers. That gives you working defaults for termination risk flags, severance posture and handbook policies rather than your own positions. The closing message says that when a skill's output feels off, the cause is usually a default you should tune.